The helper request session ID in Claude for M365, Anthropic's Office add-ins, identifies calls that the add-in sends to the model endpoint besides chat messages, such as the one that summarizes a long conversation. It is made from three parts: the kind of helper request, the device identifier, and the date in UTC. As a result, helper requests of one kind from one device on one day share a session ID. A chat message differs, since its session ID is the conversation's ID.